**Troubleshooting: setup added a new CA to a Claude Enterprise MCP tunnel**

*Symptom.* Your MCP tunnel install in Claude Enterprise used to work. After setup ran, an Owner (a user with the Owner or Primary Owner role) opens the tunnel's page from **Organization settings > Tunnels** in claude.ai and sees under **Certificates** a certificate authority (CA) that setup added.

*Cause.* The CA that the install had stored was lost. The repair is to move the install onto the CA that setup added.

*Where to work.* You need OpenSSL 3. On Helm, make the switch in the cluster. On Docker Compose, make it on the first host.

*Fix.* Work through three stages, in this order:

1. Serve the new certificate.
2. Check the new CA, first by fingerprint and then with a tool call test.
3. Revoke the old CA and the setup token.

Stage 1 opens with a gate. Use `openssl verify` to confirm that the stored CA signed the stored server certificate. On Docker Compose, run this from the install's deployment directory:

```bash
sudo openssl verify -no-CApath -no-CAstore -CAfile data/ca.crt data/tls.crt
```

Output of `OK` lets you go on. With any other result, stop and leave every CA and token unrevoked.

*Applies to.* A research preview tunnel in claude.ai can use this repair only on release 3.0.0 or later. You can recognize such a tunnel by a **Beta** badge, a **Beta token**, or a missing **Connect tokens** section on its page.